An engineer at an insurance firm has built a handy tool in spare hours and wonders what persuades a company to assign people to a project like that.

Claude Design, Anthropic's tool for making visuals with Claude, offers one case. It started as a side project of product designer Nate Parrott. By his account, published July 24, 2026, the turning point was an idea pitch session during an Anthropic Labs team offsite. Every person there put together slides with the tool, and they often did so in the middle of the meeting, before their turn to present. Parrott says this was when he first realized how compelling Claude Design was. He also says that the session convinced the Labs team to staff it, which moved Claude Design from a side project to a real project.